**The limits of what `not_captured` tells you**

`not_captured` states one thing about a turn in a Claude Enterprise Compliance API local session transcript: no content is available for it. The value appears in `provenance.reason` on a `content_unavailable` message, whose `content` array is empty. It is not proof that no record was stored. Content withheld from the Compliance API under Anthropic's data-handling policies carries this same reason, as do individual turns withheld inside an otherwise captured session. An unusable customer-managed key is the one exception and produces 503 Service Unavailable.